**Q: It's an organization-level endpoint, so I assumed my Admin API key would let me fetch a federation issuer. Is that right?**

No. Although the path starts with `/v1/organizations`, the Claude API's Get Federation Issuer endpoint (`GET /v1/organizations/federation_issuers/{federation_issuer_id}`) does not accept Admin API keys. The credential it requires is an OAuth access token with the `org:admin` scope, sent as a bearer token in the `Authorization` header.

To read a federation issuer, meaning an external OIDC identity provider your organization has registered, swap the Admin API key for such a token. You can get one by running `ant auth login --scope org:admin` or through a workload identity federation rule.